When a TypeScript Agent SDK hook needs to rule on a tool call, it has four verdicts to pick from: `"allow"`, `"deny"`, `"ask"` and `"defer"`. The verdict goes in `permissionDecision`, with an explanation in `permissionDecisionReason` if wanted. The same object may also hold an `updatedInput` record and an `additionalContext` string. All four fields are optional, and they belong to the `hookSpecificOutput` variant for the `PreToolUse` event.

```typescript
{
  hookEventName: "PreToolUse";
  permissionDecision?: "allow" | "deny" | "ask" | "defer";
  permissionDecisionReason?: string;
  updatedInput?: Record<string, unknown>;
  additionalContext?: string;
}
```